An engineer uses Claude Code twice in a day, and only one session turns up in Anthropic's Compliance API. The one found ran on the engineer's machine under a Claude Enterprise sign-in, so the local session endpoints list it. The missing one is likely a Claude Code cloud session, which both session families skip except when it belongs to a project in the new projects experience (beta coverage).